**Q: How do I get my Workday onboard card in Claude?**

Ask for it, or run `workday-onboard`. That is the skill in the Sana from Workday plugin that builds your personal Workday onboard card. According to its description in the Claude marketplace, it makes one agent query for details of the signed-in worker, such as name and job title. The skill has a narrow trigger: it is to be invoked only when the user runs `workday-onboard` or asks for their Workday onboard card. An unrelated HR question is not supposed to set it off.